What does this Skill do, who looks after it, which release is deployed, what does it require, and how did it last test? An enterprise admin should be able to answer all five for any Agent Skill in use. The answers map to the fields Purpose, Owner, Version, Dependencies and Evaluation status, which belong in an internal registry. Alongside it, the organization should apply consistent naming conventions to Skill names everywhere.